A consultant is building a plan for a newly formed restaurant group that expects two years of losses before it turns a profit. He wants to be sure the model doesn't use those losses too generously against later tax.

The formula reference of the 3-statement-model skill in Anthropic's anthropics/financial-services repository has four checks on the net operating loss (NOL), where EBT is pre-tax income:

```
NOL Utilization Cap:    = NOL Utilized ≤ EBT × 80%       (must be TRUE for post-2017)
NOL Non-Negative:       = Ending NOL Balance ≥ 0         (must be TRUE)
NOL Starting Balance:   = Beginning NOL (Year 1) = 0     (must be TRUE for new business)
NOL Accumulation:       = NOL increases only when EBT < 0 (losses generate NOL)
```

For post-2017, the NOL used can't exceed 80% of EBT. The ending balance can't be negative. A new business such as his client begins Year 1 at 0. The balance grows only when EBT is below zero, because losses generate NOL.